A legal operations coordinator at a university hospital system opens a rule-versus-policy report and sees blanks where the responsible person's name should be.

Those blanks are deliberate. In the regulatory-legal plugin from Anthropic's claude-for-legal repository, the `policy-diff` skill takes policy owners from the library index in its configuration. If a matched policy has no owner set, Claude leaves the Owner cell in the summary table blank and appends a note listing the policies that lack one.

The note says to assign owners with `/regulatory-legal:cold-start-interview --redo` or by editing the policy library in `~/.claude/plugins/config/claude-for-legal/regulatory-legal/CLAUDE.md`. Owners matter because `gap-surfacer`, the skill that receives Partial and Full gaps as tracked items, needs them in order to route. Once the library is populated and owners are set, the skill has Claude say nothing about config at all.